**A `relevance` object for a Terraform plugin**

This `relevance` object, added to a plugin's entry in `marketplace.json`, tells Claude Code that the plugin is relevant to Terraform work:

```json
"relevance": {
  "topic": "Terraform",
  "signals": {
    "cli": ["terraform"],
    "filesRead": ["**/*.tf"]
  }
}
```

The `cli` signal matches when Claude runs the `terraform` command, and the `filesRead` signal matches when Claude reads a `.tf` file. Either match lets Claude Code suggest the plugin if it isn't installed. The `topic` value names the subject shown in the spinner tip. Terminal users need the marketplace allowlisted in managed settings first.